**Using your Claude skills in the terminal**

To have the skills from your Claude settings available while coding, sign in to Claude Code with that same Claude account and use v2.1.273 or a later version. Skills are knowledge and workflow packages, and what loads includes your own creations, the ones you switched on, and any that an organization owner provisioned. An API key sign-in won't bring them over, and neither will running on a cloud provider such as Amazon Bedrock. To check what arrived, run `/skills` and look under "claude.ai sync."